A sysadmin wants a terminal one-off that turns a backup log line into tidy fields. Hand-escaping nested JSON quotes inside a shell command has already broken twice.

The `ant` CLI takes the request body as YAML instead. `ant messages create` can read it from a `<<'YAML'` heredoc, and the body can use Claude's structured outputs, which make the response follow a JSON schema. Alongside `model`, `max_tokens` and `messages`, he adds `output_config` with a `format` whose `type` is `json_schema` and whose `schema` lists the fields:

```bash
ant messages create <<'YAML'
model: claude-opus-5-6
max_tokens: 1024
messages:
  - role: user
    content: Backup of db-02 finished without errors.
output_config:
  format:
    type: json_schema
    schema:
      type: object
      properties:
        host: {type: string}
        succeeded: {type: boolean}
      required: [host, succeeded]
      additionalProperties: false
YAML
```

The JSON comes back in the response's text content block.